**Least-privilege managed policy for a self-hosted sandbox worker on Claude Platform on AWS, and who gets it?**

Use `AnthropicSelfHostedEnvironmentAccess`, and attach it to the IAM principal that your environment worker authenticates as. Among the five AWS managed policies, it is the narrowest one sufficient to run a self-hosted sandbox worker. It grants six actions:

- `GetEnvironment`
- `ProcessEnvironmentWork`
- `GetSession`
- `UpdateSession`
- `GetSkill`
- `CallWithBearerToken`

`ProcessEnvironmentWork` authorizes the worker's routes for polling, acknowledging, heartbeating and stopping work, such as `GET /v1/environments/{id}/work/poll`. `CallWithBearerToken` allows API key authentication. The policy has no `Get*` or `List*` wildcards and no inference actions, and like the other managed policies it applies to `Resource: "*"`.